Gardeners using a plant-care app upload snapshots of spotted leaves along with years of their own planting notes. The developer currently runs a separate captioning step to turn each photo into words, trims the notes to the latest few weeks, and hopes to add illustrated replies.

With Claude Opus 5.5 (`claude-opus-5-5`), the captioning step is unnecessary, because the model accepts both text and images as input. Its context window, the amount of material it can hold in one request, is 1M tokens, which leaves room for long note histories. Replies through the synchronous Messages API can run to 128K tokens at most.

Illustrated replies need a different approach. Claude Opus 5.5 produces text only, so any pictures in the answer have to come from somewhere else in the app.